**Partitioning by `meetingId` or `hostUserId`**

`meetingId` and `hostUserId` are the two partition keys that the Zoom plugin's distributed meeting fallback reference recommends for command and event streams. The command plane carries REST meeting creation and update calls, and the event plane carries webhook ingestion and asynchronous projection. Keyed on either field, the streams send all updates for one meeting to the same consumer shard, the slice of the stream that a consumer handles.